**Showing only the streaming text of a `claude -p` run**

Streamed output from Claude Code's non-interactive mode is a series of JSON events, while a terminal user often wants just the words appearing as one continuous flow. Piping the stream through jq, a JSON parsing tool, and keeping only the text deltas achieves this. Quotes disappear with jq's `-r` (raw strings), and line breaks between tokens disappear with `-j`:

```bash
claude -p "Write a poem" --output-format stream-json --verbose --include-partial-messages | \
  jq -rj 'select(.type == "stream_event" and .event.delta.type? == "text_delta") | .event.delta.text'
```